**I'd like to cache approvals per site in my browser toolset `confirm` callback (Anthropic Python SDK). Can I treat `context.tab_url` as the page the browser is on right now?**

It isn't a live reading. In `browser_toolset_20260801`, `context.tab_url` is the target tab's URL as your driver gave it in its last state report. The page may have navigated since then, and an approved call runs wherever the tab has ended up.

A value of `None` needs care as well. It appears on the first call and for a tab the report doesn't list, and it means the page is unknown. It does not mean the tab is empty.

For a per-site approval cache, ask the person again whenever the URL is missing or has no host, as with `about:blank` or a browser error page.